On AWS, three routes to Claude can resend a declined request to a second model from application code: Amazon Bedrock, Amazon Bedrock (bedrock-runtime) and Claude Platform on AWS. Google Cloud adds two, Claude Models on Google Cloud (Anthropic managed) and Claude Models on Google Cloud (Google managed). Microsoft Foundry and the Claude API complete the set. Each of them gives stable status to retrying a refused request on another model after `stop_reason: "refusal"`.